**How to extend or turn off Claude Code's hipaa-default mod**

`hipaa-default` is a mod built into Claude Code for organizations under HIPAA; a mod is a plugin whose behaviour lives in a hooks module. Its source is in `mods/hipaa-default` of the anthropics/claude-code repository. It has three rules, `blocked-tool`, `unread-ceiling` and `direct-call`, each on the `tool.check` event.

**To add a rule**

1. Create one file under `hooks/rules/`, beside existing ones such as `hooks/rules/blocked-tool.ts`.
2. Add one hook in `hooks/register.ts`, together with its `.catch`. In this mod, where a hook fails, its `.catch` refuses and passes the same callers.
3. Add one row to the rules table in the mod's README, whose columns are Rule, Event and What it holds.

The rule belongs to a mod that holds first place in the `prepend` tier, before the `sec-default` mod and before anything named in `prependPlugins`. No other hook answers over `hipaa-default` or goes on past it.

**To turn the mod off**

Set this entry in managed settings:

```json
{
  "enabledPlugins": {
    "cc-plugin-hipaa-default@builtin": false
  }
}
```

Managed settings are the only place where this works. The same entry in any other settings file leaves the mod on, and running `/plugin disable` leaves it on as well.